**`thinking: {"type": "enabled"}` restricts `tool_choice`**

This setting turns on manual extended thinking in a Claude Messages API request, and it removes the option of forcing a tool call on any Claude model. The forcing `tool_choice` types, `any` and `tool`, can't be combined with it. Only `auto` (the default) and `none` are supported. Use `auto` and say in the prompt when to use the tool.

```json
{
  "model": "claude-sonnet-4-6",
  "thinking": { "type": "enabled", "budget_tokens": 10000 },
  "tool_choice": { "type": "auto" }
}
```